Anthropic's Compliance API serves audit and compliance data. An organization has to set it up before use, and the API has its own key types. It is separate from the two product analytics APIs, which are the Claude Code Analytics API, called with a Console Admin API key, and the Claude Enterprise Analytics API, called with an Analytics API key created in claude.ai. Setup instructions for the Compliance API are at https://platform.claude.com/docs/en/manage-claude/compliance-api-access.